The Amazon Bedrock pricing page, at aws.amazon.com/bedrock/pricing/, is the official price reference for Claude on Amazon Bedrock. Its Google counterpart, at cloud.google.com/vertex-ai/generative-ai/pricing#claude-models, holds the official prices for Claude Models on Google Cloud (Google managed). Both products are partner-operated cloud platforms, meaning that the cloud provider invoices you, and each provider publishes the prices for its own platform.